**Operator service account change: follow-up tasks**

Changing the operator service account, the account that bills customers of a Linked billing (Claude Platform OAuth beta) app, leaves three things to handle:

* The back end must authenticate as the new account.
* The new account must be a member of the app's default workspace, where customer-token requests run.
* Each customer whose access tokens the back end uses must link again.

Customers billed only as the operator service account need nothing more.